An off-by-one bug appears in a cooking-school study app. Its "show me where" link opens the wrong page of a PDF textbook, though it works for plain-text handouts. The developer adds 1 to every location before displaying it.

In the citations feature of the Claude API, a citation's location format depends on the type of document cited:

- PDF: a page number range, 1-indexed.
- Plain text: a character index range, 0-indexed.
- Custom content: a content block index range, 0-indexed, into the original content list provided.

PDF page numbers already start at 1, so adding 1 lands a page late. The app needs a separate branch for each document type: open the page as given for PDFs, slice the string for plain text, and index the list for custom content. In all three formats the end of the range is exclusive.